A data analyst at a stamping plant joins sensor logs to maintenance records and assumes that dates are the easy part, something to tidy up for display at the end. She wonders why a tool would fuss over clocks.

Anthropic's Claude for Manufacturing plugin, in the GitHub repository anthropics/claude-plugins-official, takes the opposite view. Its shared guidance file `absent-is-not-zero.md` calls cross-system timestamp alignment "the highest-risk correctness issue in this build." The file treats time as a correctness problem, not a formatting one. Its reason is that a misaligned timestamp is a hole in the data that looks like a value. The topic sits in a file devoted to gaps that a skill could mistake for facts about the plant. The plugin is a reference implementation that is not actively maintained.